**Decision guide: revoke, hold or replace during a Claude Enterprise MCP tunnel check**

You are an Owner, checking an MCP tunnel in Claude Enterprise during a compromise response. The engineer has handed over the list of expected certificate authorities (CAs). Revoking has an immediate cost: any install still using a revoked CA fails its requests at once, until an Owner adds the CA back or it is replaced.

**First, ask whether an unrecorded CA could explain a certificate.** It accounts for one certificate only when all three statements are true:

- A case for an unprinted CA applies. The cases are a failed or unfinished CA replacement, a lost CA, a return to the old CA, or an install that has ever connected and now prints nothing or a fingerprint missing from **Certificates**.
- A running proxy might still serve that CA.
- Your records hold no fingerprint for it.

With all three true, revoke no certificate on this tunnel, contact your Anthropic account team, and go on to check the tokens.

**Next, compare Certificates with the list, check each token, and follow the first case that applies.**

| Finding | Action |
| --- | --- |
| A certificate or token that no cluster or host uses and no Owner recognizes | Revoke it, unless the allowance above forbids that. Respond to a compromised MCP tunnel either way. |
| Your own CA was revoked | Calls fail until the CA is replaced. If a connect token leaked, have new connect tokens deployed first. Then ask the engineer to follow the steps for a revoked CA. |